**Why set `ApiKey` and `AuthToken` to `null` in C#?**

*A teammate's PR adds `X-Api-Key` through `ExtraHeaders` and also nulls two properties. Those nulls look redundant to me. Can I delete them?*

Keep them. Version 13 of the Anthropic C# SDK (Claude API version `2026-10-21`) sends API keys as `Authorization: Bearer <key>`, so a proxy that reads `X-Api-Key` needs the header set by hand:

```csharp
AnthropicClient client = new(
    new ClientOptions
    {
        ApiKey = null,
        AuthToken = null,
        ExtraHeaders = new Dictionary<string, string> { ["X-Api-Key"] = apiKey },
    }
);
```

The two `null` values prevent a credential found in the environment from being sent alongside your header. Without them, a value in `ANTHROPIC_API_KEY` or `ANTHROPIC_AUTH_TOKEN` could go out as well.